**Exporting a team's shared workspace**

A research nonprofit's grant writers keep their work in shared spaces on claude.ai, with standing instructions and reference documents. A developer's archive job copies only chats, so he has been asking writers to send him the shared material by hand.

Those spaces are projects, which bundle related chats with custom instructions, knowledge base content, and attached files or text documents. For Claude Enterprise organizations, the Compliance API exposes them through List projects, Get project details, List project attachments, and Get project document content. This request lists a project's attachments, using a Compliance Access Key with the `read:compliance_user_data` scope:

```bash
curl --fail-with-body -sS -G \
  "https://api.anthropic.com/v1/compliance/apps/projects/claude_proj_01KGp4eZNug9ri4kE35RSppq/attachments" \
  -H "x-api-key: $ANTHROPIC_COMPLIANCE_ACCESS_KEY" \
  -H "anthropic-version: 2026-10-21"
```

The same four endpoints also return projects in the new projects experience, in which Claude runs the work in remote sessions, so the archive job reaches both kinds through them.